A developer who turns on cache diagnostics only after noticing a miss, passing the `id` of a response whose request had no `diagnostics` object, gives the Claude API nothing to compare against. Fingerprints are stored only for requests that opted in. An `id` from another workspace, or from a request sent too long ago, typically fails the same way. None of this shows that the prompt differed. Opting in on every turn and spacing turns closely prevents the result, whose `cache_miss_reason` type is `previous_message_not_found`.